The value of `mcp_server_name`, set on an `mcp_toolset` entry in `tools`, has to equal the `name` of a server defined in `mcp_servers`. That match is how the Claude API's MCP connector (beta `mcp-client-2025-11-20`) ties a toolset to the remote MCP server whose tools Claude calls. Every listed server must be referenced by exactly one toolset. In this Python example, `example-mcp` appears on both sides.

```python
mcp_servers=[{"type": "url", "url": "https://example/sse", "name": "example-mcp"}],
tools=[{"type": "mcp_toolset", "mcp_server_name": "example-mcp"}],
```